**Q: HTTP headers are case-insensitive, so my client can write `=?BASE64?SGVsbG8=?=` and an MCP server will still decode it, right?**

It won't. Header names are case-insensitive under MCP SEP-2243 (created 2026-02-04), the proposal that mirrors JSON-RPC body fields into HTTP headers on the Streamable HTTP transport, but the Base64 marker is part of the header value and has to be lowercase. A server recognizes only `=?base64?` as the prefix of an encoded value:

```
=?base64?SGVsbG8=?=   decoded to "Hello"
=?BASE64?SGVsbG8=?=   treated as a literal value
```

With the uppercase prefix, the server takes the whole string `=?BASE64?SGVsbG8=?=` literally and never decodes it to `"Hello"`. Change your client to emit the lowercase prefix.